**True or false: six claims about Claude's effort parameter**

Effort sets how many tokens Claude spends on a response. Each claim concerns the models that support it, such as Claude Sonnet 5.5.

1. *"`adaptive` is the effort level that lets Claude choose."* **False.** It is a thinking mode, and it does not belong in the `effort` field.

2. *"At `max`, Claude Sonnet 5.5 thinks on every request of a tool-use loop."* **False.** Higher levels make thinking more likely and longer, yet follow-up requests that only handle tool results can go without it at any level. Lower levels can also omit thinking on simpler problems.

3. *"Editing the top-level `output_config.effort` between Messages API requests can cost cached prefixes."* **True.** That value covers the whole request and shapes the rendered prompt, so prefixes cached on earlier turns can be invalidated.

4. *"Claude Managed Agents needs effort switched on, and its default always mirrors the Messages API."* **False on both counts.** Effort is always on. Its level is set as `effort` on the agent's model object or in a session's model override, and the default used without a value differs from the Messages API default for some models.

5. *"Effort is eligible for zero data retention."* **True, with a condition.** Restrictions apply to Covered Models. The feature, offered on select models, is also eligible for HIPAA readiness.

6. *"Claude Opus 4.5 retires on the same date everywhere."* **False as a rule.** The deprecation applies to Anthropic-operated platforms, and partner-operated platforms set their schedules themselves.